"Zero lost reasoning in a week of traffic," says a contractor's handover note for a beekeeping log assistant on Claude Sonnet 5.5. The evidence is that no saved response mentions a discarded block.

That evidence proves nothing if the requests lacked the beta header `thinking-binding-controls-2026-08-01`. The Messages API reports removed or failed `thinking` blocks (Claude's earlier reasoning, replayed with the history) in the response field `input_transformations`, and without the header that field is left out altogether. Drops then happen silently. Add the header and treat a missing field and an empty one differently:

```python
report = body.get("input_transformations")
if report is None:
    status = "unknown: no report"
elif report == []:
    status = "nothing dropped, nothing failed"
else:
    status = "affected blocks: %d" % len(report)
```

The header by itself neither turns enforcement on nor changes what the model receives.